**Identifying the MCP Inspector to an authorization server**

During a login test of a Model Context Protocol (MCP) server, the MCP Inspector can identify itself in two ways. If the client is already registered at the authorization server, register the Inspector's redirect URI (default `http://127.0.0.1:6276/oauth/callback`) and supply `--client-id`, with `--client-secret` added only for a client that has one. The alternative is to host a client metadata document, list that redirect URI under `redirect_uris`, and place it where the authorization server can fetch it. Its address goes in `--client-metadata-url`.